**Q: Claude batch misbehaving, not sure why. What's the checklist?**

Start with size. A batch submitted to the Message Batches API must not exceed 256 MB in total request size, and an oversized one might come back with a 413 `request_too_large` error. Breaking the data into multiple batches is the way around that.

Next, look at the `model` value in every request, because each one has to name a model that the Message Batches API supports. Then confirm that the batch hasn't been canceled.

Two further checks are worth making: every request needs a unique `custom_id`, and results can be downloaded only within 29 days of the batch's `created_at` time.